Removing the `bin/aomhost` directory and then placing the Microsoft VC++ (Visual C++) runtime DLLs alongside the SDK DLLs, in the same directory, is how a Zoom Meeting SDK Windows app gets its runtime libraries on the architecture most deployments use. The removal comes before the copy. The partner-built Zoom plugin's deployment guide, found in Anthropic's knowledge-work-plugins repository, gives these instructions for x64.